Where a tool comes from decides how it is attached to an agent in Claude Managed Agents (beta). If the tools are offered by an MCP server, the agent gets them through the MCP connector. If the operation is one that your own application performs, such as fetching the current weather for a city, your code runs it apart from Claude and returns the output so that Claude can continue its work. Managed Agents calls this second kind a custom tool, or user-defined tool.